**Q: "External Storage" keeps turning up in the Claude Admin API. Is that something different from the customer buckets we use with Enterprise Frontier Safeguards?**

They are the same thing. With Enterprise Frontier Safeguards (EFS), a customer of your platform can hold their own bucket and key, and External Storage is the Admin API's name for those buckets. To list a customer's registered buckets, send this request with a credential for the Admin API:

```
GET /v1/organizations/external_storage
```

To limit the results to particular customers, add the `user_profile_ids[]` filter, which accepts up to 10 user profile IDs. The path contains no word like "bucket", so look for `external_storage` in the API and in the Python SDK.